**Q: I'm pretty new to this. My Claude agent takes a screenshot after every click and the conversation keeps getting bigger. What's the easiest way to stop the tokens piling up?**

Use a rolling buffer, which Anthropic's article "Best practices for computer and browser use with Claude" (May 13, 2026) calls the simplest way to keep token counts bounded. You keep only the N most recent screenshots and drop the rest. In practice, before each API call you walk the message array and swap older image blocks for a short placeholder, such as a text block saying "[Image omitted]". Anthropic advises doing those swaps in batches rather than one at a time, so that prompt caching keeps working.